**Calling Claude over raw HTTP: how do I enable the runner's hooks?**

*We don't use an SDK. I'd like error interception and result modification in our requests, but I can't work out which parameters to set.*

No such parameters exist. The tool runner (beta) is a helper in the Python, TypeScript, Java, Go, Ruby, PHP, and C# Claude SDKs that automates the tool-calling loop. Its intervention hooks are features of those SDKs, not separate parameters of the Claude API. That covers error interception, result modification, per-turn retries, and take-over (denying a call from the loop, which works only in some SDKs).

Without an SDK you write the agentic loop yourself, so your own code can inspect or edit each tool result before sending it.